Fix critical issues first, address important issues, consider suggestions, then re-run the review after fixes: that is the Recommended Action order at the end of a review report. Above it, issues are written as `[agent-name]: Issue description [file:line]`, with findings grouped under Critical Issues, Important Issues and Suggestions, followed by Strengths for what is well done in the PR. The report is the "PR Review Summary", the output template of `/pr-review-toolkit:review-pr` in the PR Review Toolkit plugin.